The payload of `workflow_run.created`, a Claude Managed Agents (beta) event, describes a dynamic workflow run that now exists in the session. It has four notable fields:

- `workflow_run_id` is the run's identifier and begins with `wrun_`.
- `name` is written by the model or assigned by the server.
- `description` is `null` when the workflow supplies none.
- `phases` holds the phases that the workflow declares.

A status event for the run comes after `workflow_run.created`.